**Isolated Claude Code sessions without git**

Teams whose code lives in Mercurial, Perforce or SVN can still isolate their Claude Code sessions from one another, as git users do with worktrees. For these non-git version control systems, the isolation is configured through hooks in `settings.json`. Two hooks need to be defined there, and their names are `WorktreeCreate` and `WorktreeRemove`.